**A reviewer looks for passwords in the config**

During code review, Sam opens a teammate's `gateway.yaml` for Claude apps gateway, the private HTTPS endpoint that Claude Code developers sign in to. He expects to find a client secret typed in plain text, since the file gets copied into a container image on ECS.

None is there. Anthropic's AWS example, a working example rather than a supported production deployment, keeps the file free of secret values because each credential resolves at boot through expansion. On ECS, `${VAR}` expansion reads environment variables: `${OIDC_CLIENT_SECRET}`, `${GATEWAY_JWT_SECRET}` and `${GATEWAY_POSTGRES_URL}`. On EKS, `${file:...}` expansion reads files mounted at `/secrets`.

The ECS form:

```yaml
session:
  jwt_secret: ${GATEWAY_JWT_SECRET}
```

The EKS form:

```yaml
session:
  jwt_secret: ${file:/secrets/jwt-secret}
```

Sam checks that `client_secret`, `jwt_secret` and `postgres_url` all hold such references and approves the change.